**Two values to collect whichever way people authenticate**

Kwame's startup hasn't decided whether staff will sign in individually or share a key, but the colleague who knows their AWS account leaves for vacation tomorrow. Kwame wants to collect whatever he'll need either way.

To connect Claude Desktop on 3P (19.9903.0 or later) to Claude Platform on AWS, all four methods (AWS sign-in, AWS profile, API key and helper script) need the same two fields:

- **Workspace region**, configuration key `inferenceAnthropicAwsRegion`, is the workspace's AWS region, such as `us-west-2`.
- **Workspace ID**, configuration key `inferenceAnthropicAwsWorkspaceId`, is the ID that starts with `wrkspc_`.

Both values are in the AWS Console under **Claude Platform on AWS > Workspaces**. The region sets the address that Claude Desktop calls, not where inference runs. Each method adds its own fields on top of these two.